**I run IT for a school and I'm tempted to just stay out of AI altogether. What's the argument from the RileyBot people for getting involved, and why wouldn't existing school software do the job?**

Anthropic's case study on RileyBot, a Claude-powered learning assistant for K-12 students, argues that staying out doesn't keep students away from AI. If schools don't help students use it safely and productively, students will likely use AI tools on their smartphones without any school oversight.

On existing software, the case study says schools often find it hard to locate technology built specifically for education as opposed to retrofitted corporate tools. RileyBot architect Adam Webster put it this way: "Most educational tools aren't built for education. They're just an afterthought - companies build their main product first, then create a school version."